**Q: My coworker can pick "Always allow" for a connector tool in Claude, but my menu only shows two choices. Why?**

You probably have different effective ceilings. On Claude Enterprise plans, the effective ceiling for a connector tool is the stricter of the organization-wide tool policy and the highest grant across your custom roles, and it determines what your personal per-tool approval menu offers:

- A ceiling of "Always allow" offers "Always allow," "Needs approval," "Blocked," and "Always ask" if that option is available.
- A ceiling of "Always ask" offers only "Needs approval" and "Blocked."
- A ceiling of "Blocked" grays the tool out.

Two choices means your ceiling is "Always ask." You can't raise it from your own settings, so ask an administrator to review your role grants.